**What characters are safe in an MCP connector server name?**

*Setting naming conventions for about a dozen servers before we adopt Claude Sonnet 5.6. All current names work on Claude Sonnet 5.5, and I'd like to avoid surprises.*

Short names built from ASCII letters, digits, hyphens, and underscores are safe and need no change. A name like `billing_tools-2` fits that pattern. Outside it, working on Claude Sonnet 5.5 isn't proof: with the MCP connector, Claude Sonnet 5.6 returns a 400 error for some server names that Claude Sonnet 5.5 accepts. `localhost:8080` is one that fails, because of the colon. For any name that is long or uses other characters, send a test request to Claude Sonnet 5.6 and rename the server if the API rejects it.